**Letting Claude work out the steps**

Some applications tell Claude what outcome is wanted, provide tools, and leave it to Claude to determine how those tools get the job done. No predetermined list of steps drives the process, only the goal and the available tools. This strategy for multi-step tasks is called an agent. A developer who has used tools with Claude and let it figure out how to finish a task has already seen an agent at work.